Agent Skills have no single attachment method on Claude Platform; the product in use decides it. With the Messages API, Skills are listed in `container.skills`, alongside the code execution tool whose container runs them. With Managed Agents there are two choices: put them in the agent's `skills` array, or load them from a GitHub repository that is mounted on the session. A Skill is a modular package of instructions, metadata and optional resources.